What Claude can reach in a legal team's platform depends, in one marketplace integration, on who is using it: the limit is that person's own permissions and record access, and there is a full audit trail. This is how LawVu, the operating system for in-house legal teams, describes access for its connection to Claude in the Claude marketplace.